# Worked Example: From an MCP Server Problem to a SEP Comment

Dana maintains a Model Context Protocol (MCP) server that exposes a large set of tools. She would like clients to learn about those tools as they need them instead of ingesting the whole catalog up front, and she wants to influence how the protocol handles this.

**Locating the priority area.** In the MCP roadmap last updated 2026-11-16, her concern matches "progressive discovery" under Improved Primitives. The work belongs to the Core Primitives Working Group (WG), which the roadmap described as forming during that period.

**Checking whether newcomers fit.** Dana wonders whether a group that is still forming can use her help. The roadmap says that every priority area is backed by a Working Group or has one taking shape, and that there is room for additional contributors in all of them.

**Joining.** To find her way in, she opens the Working and Interest Groups page of the MCP documentation and visits the community channels. These are the entry points for joining either a WG or an Interest Group (IG).

**Engaging with proposals.** Specification Enhancement Proposals (SEPs) are open to her in two ways: she can open one, or she can weigh in on one that someone else opened. Either way the SEP guidelines come first, so she reads them and then decides to begin by commenting on an existing proposal.

**If she later writes her own.** She would raise the idea with the Core Primitives WG and bring its support with the proposal, since SEPs with Working Group backing and a clear line to the roadmap move fastest. The roadmap is not a firm commitment, and items on it may be delivered differently or deferred.